**Context editing, on-demand compaction and threshold compaction**

Context editing, in the Claude Messages API, clears selected content from the conversation history as it grows, for example old tool results or old thinking blocks. On-demand compaction, another Messages API feature, replaces earlier messages with a summary that Claude writes at the application's request. Threshold compaction on Claude Platform needs no such request: once a conversation reaches a token threshold, the API summarizes older context inside the request automatically.